An empty IAM role sits in a solar installer's AWS account. The developer made it so that an agent could compile panel-output reports each weekend unattended, but he has not yet decided who may assume it or what it may do.

On Claude Platform on AWS, each run of a scheduled deployment (a beta feature of Claude Managed Agents that starts sessions on a cron schedule) creates its session as that role. The role needs two things.

Its trust policy must allow the service principal `aws-external-anthropic.amazonaws.com` to call:

- `sts:AssumeRole`
- `sts:SetSourceIdentity`

Its permissions must allow:

- `aws-external-anthropic:CreateSession`
- `sts:GetWebIdentityToken`
- `sts:TagGetWebIdentityToken`

He then names the role in `execution_identity` when he creates the agent, which is the only time it can be set.